**Anatomy of a permission row in a Claude Enterprise custom role**

What a custom role grants in a Claude Enterprise organization is expressed as a list of `rbac_role_permission` objects, read through the Admin API at `GET /v1/organizations/rbac_roles/{rbac_role_id}/permissions` with the `read:members` scope. Every object has two halves. The `resource` says what the permission applies to, and the `action` says what is granted there. A resource is one of five things: the organization's product features, a connector tool, a connector OAuth scope, one connector, or every connector.

A narrow row names a single tool:

```json
{
  "type": "rbac_role_permission",
  "resource": {
    "type": "connector_tool",
    "connector_id": "mcpsrv_01WxYzAbCdEfGhIjKlMnOp",
    "tool_name": "search_tickets"
  },
  "action": "use"
}
```

A broad row takes the same space and means far more:

```json
{
  "type": "rbac_role_permission",
  "resource": {
    "type": "organization",
    "organization_id": "12345678-1234-5678-1234-567812345678"
  },
  "action": "capability_access_all_ga"
}
```

The second row is a blanket grant. On an `organization` resource, `capability_access_all_ga` stands for every stable product feature, meaning each one not labeled beta or research preview, and `capability_access_all` stands for every product feature. The API returns the grant as that one row and does not unfold it into individual features, so anyone counting a role's access has to credit the role with everything the variant describes.

Three things stay outside both variants: model access, the admin-panel permissions whose names begin with `permission_`, and `inference_hooks_inspection`. A role has `inference_hooks_inspection` only when a row names it.

Rows can also be absent for a reason unrelated to the role. Permissions for features that the organization does not have enabled are dropped from the response, which is why a page may hold fewer than `limit` rows while `has_more` still reads `true`.